# Worked Example: Repairing an AnnData Object for scvi-tools

Suppose an AnnData object `adata` fails in several ways during scvi-tools setup. The repairs below come from the troubleshooting guide of the scvi-tools skill in Anthropic's bio-research plugin.

The first failure says that `batch_key` is not found. That error, like its `labels_key` counterpart, means the name passed in does not match a column of `adata.obs`. Listing the columns and scanning for likely names reveals the right one.

```python
print(adata.obs.columns.tolist())
for col in adata.obs.columns:
    if 'batch' in col.lower() or 'sample' in col.lower():
        print(f"Potential batch column: {col}")
```

Next comes the question of whether `adata.X` holds integer counts. Printing `adata.X.max()` and testing `np.allclose(adata.X.data, adata.X.data.astype(int))` answers it. If the values turn out to be normalized and `adata.raw` is not None, `adata = adata.raw.to_adata()` recovers the data.

A sparse matrix error follows, caused by an incompatible sparse format or by code expecting a dense array. CSR is the most compatible sparse format, so `adata.X = csr_matrix(adata.X)` is the first choice. Densifying with `adata.X.toarray()` is reserved for data where `adata.n_obs * adata.n_vars < 1e8`.

Finally, missing values or corruption can leave NaN or Inf entries. The repair counts the bad values, sets NaN and Inf to 0, clips negatives, and stores the result as CSR.

```python
import numpy as np
from scipy.sparse import csr_matrix

X = adata.X.toarray() if hasattr(adata.X, 'toarray') else adata.X
print(f"NaN count: {np.isnan(X).sum()}")
print(f"Inf count: {np.isinf(X).sum()}")
print(f"Negative count: {(X < 0).sum()}")

X = np.nan_to_num(X, nan=0, posinf=0, neginf=0)
X = np.clip(X, 0, None)
adata.X = csr_matrix(X)
```